A legal team that wants to change how Anthropic's AI Governance plugin understands its practice has two routes: edit the Markdown profile by hand, or rebuild it by running the setup interview again.

```
/ai-governance-legal:cold-start-interview --redo
```

That file is dated and titled "AI Governance Practice Profile". Claude fills it in from a template at the end of the cold-start-interview skill, which is part of the `ai-governance-legal` plugin in the claude-for-legal repository.